Whether you can list the exact steps of a task in advance decides how to structure a Claude application. If you can, the better fit is a workflow, meaning a structured, predefined sequence. If the route to the result is unclear, hand Claude the goal along with some tools and let it plan, which is the design called an agent. This rule of thumb comes from the Claude Academy course on Claude with Google Cloud's Vertex AI, which also warns that the agent approach has significant reliability and cost drawbacks.